**Q: How do I start up the Zoom Video SDK in C++ on Linux?**

The initialization pattern in the Zoom plugin's `video-sdk/linux` skill (Anthropic's knowledge-work-plugins repository) starts with `USING_ZOOM_VIDEO_SDK_NAMESPACE` and creates an `IZoomVideoSDK*` with `CreateZoomVideoSDKObj()`. It fills a `ZoomVideoSDKInitParams` with the domain `"https://zoom.us"`, logging enabled, a log file prefix, heap memory mode for video, share and audio raw data, and `enableIndirectRawdata` set to false. Calling `initialize(init_params)` returns a `ZoomVideoSDKErrors` value.

```cpp
#include "zoom_video_sdk_api.h"
#include "zoom_video_sdk_interface.h"
#include "zoom_video_sdk_delegate_interface.h"

USING_ZOOM_VIDEO_SDK_NAMESPACE

IZoomVideoSDK* video_sdk_obj = CreateZoomVideoSDKObj();

ZoomVideoSDKInitParams init_params;
init_params.domain = "https://zoom.us";
init_params.enableLog = true;
init_params.logFilePrefix = "my_bot";
init_params.videoRawDataMemoryMode = ZoomVideoSDKRawDataMemoryModeHeap;
init_params.shareRawDataMemoryMode = ZoomVideoSDKRawDataMemoryModeHeap;
init_params.audioRawDataMemoryMode = ZoomVideoSDKRawDataMemoryModeHeap;
init_params.enableIndirectRawdata = false;

ZoomVideoSDKErrors err = video_sdk_obj->initialize(init_params);
```